**Do I attach allowed IP ranges to each Claude API key separately? That's how I pictured it working.**

No. Claude's IP allowlisting, a beta feature, uses a list of IP ranges that applies to the entire organization. An organization admin or owner builds that list in settings, and you can also change it from your own systems with the Admin API.

Enforcement happens request by request. When a covered request arrives, Anthropic checks its public IP address against the organization's list and denies the request if the address isn't allowed. The value being compared is the public address, so that is the one your ranges have to include.